**Q: Am I right that the small-business plugin asks about my Canva brand kit once and then remembers it?**

You are. In Anthropic's small-business plugin, the first time a skill delivers to Canva it runs `list-brand-kits` and asks you once which kit to apply. Choosing none is also an option. The skill records the kit's name and id as the `Canva brand kit` line of your business profile. On later runs, skills pass that stored id as `brand_kit_id` and do not ask again. This is part of the `canva` output preference, under which deliverables are created as Canva Docs through the Canva connector.